# Ticket routing: which team owns a Claude API 400, 403, 404 or 413?

Automatic routing by status sends some Claude error tickets to people who can't fix them. These rules use the message and the platform as well.

**Application developers take 404 and 413.** A 404 `not_found_error` is solved in the request URL, by verifying the endpoint path and any resource IDs. A 413 `request_too_large` means that the request exceeds the byte maximum of its endpoint.

**A 400 is split by its message.** When an `invalid_request_error` message names a format or content problem, developers own it. The API also answers 400 once usage reaches a spend limit that you set for the organization or a workspace, and that ticket belongs to whoever manages the limit. Limits on the Claude Code workspace differ, because they can surface as a 429.

**A 403 depends on the caller and the platform.**

- *General case.* The `permission_error` type means that the API key isn't permitted to use the resource. An administrator reviews organization access and workspace settings in the Claude Console.
- *Claude Code or the Claude Agent SDK.* Ask the user whether the conversation being continued came from another organization, which can cause a 403.
- *Claude Models on Google Cloud (Anthropic managed).* Google Cloud screens every request before Anthropic receives it. The cloud administrator verifies that `claude.googleapis.com` is enabled on the project and that the caller's IAM role allows the request.
- *The same platform, with `Permission 'UNKNOWN' denied` in the error.* Route this one to developers. The request's path names a route that Google Cloud doesn't offer, and no IAM role repairs that.